**A colleague told me we can use the complete Anthropic API while still paying and logging in through AWS. Did I hear that right?**

Yes, that describes Claude Platform on AWS. It gives developers access to the full Anthropic API, and AWS takes care of two things around it: billing and sign-in. Anthropic's webinar "Enterprise Transformation with Claude on AWS: Paths to Production" describes this option as built for teams that want frontier developer features from day one. Claude Platform on AWS is a separate path from Claude on Amazon Bedrock, where Claude is served by AWS, so check which of the two names your colleague has in mind.